**`status.healthy: false` with no failure event**

`status.healthy` can read `false` for a customer-owned storage bucket although no `external_storage.failed` event reached your Claude API organization webhook endpoint (beta). This can happen when the bucket failed before you added the storage events to an endpoint. It can also happen when buckets at several organizations, including yours, start failing on the same day. In that second case you might miss `external_storage.recovered` and Anthropic's emails as well, and the field is usually `false`.